**The `io.modelcontextprotocol/protocolVersion` field**

`io.modelcontextprotocol/protocolVersion` is a required string field that SEP-2575, the Model Context Protocol (MCP) proposal created 2025-06-18, adds to the `RequestMetaObject` interface. It holds the MCP protocol version used for a request, which MUST be embedded in the `_meta` field of the request payload. It sits beside the optional `progressToken`, as this TypeScript diff shows:

```ts
export interface RequestMetaObject extends MetaObject {
  progressToken?: ProgressToken;
+ "io.modelcontextprotocol/protocolVersion": string;
}
```

SEP-2575 is a Final historical record, and the current MCP specification takes precedence.